A team that authenticates with AWS credentials deletes a Skill by signing the request with SigV4. The command uses the region (in both the hostname and the signing string), an access key ID, a secret access key, a session token and a workspace ID:

```bash
curl https://aws-external-anthropic.$AWS_REGION.api.aws/v1/skills/$SKILL_ID \
    -X DELETE \
    -H 'anthropic-version: 2026-10-21' \
    --aws-sigv4 "aws:amz:$AWS_REGION:aws-external-anthropic" \
    --user "$AWS_ACCESS_KEY_ID:$AWS_SECRET_ACCESS_KEY" \
    -H "x-amz-security-token: $AWS_SESSION_TOKEN" \
    -H "anthropic-workspace-id: $ANTHROPIC_AWS_WORKSPACE_ID"
```

This is the Delete Skill call as it is made on Claude Platform on AWS.